An hour after pointing the `us` region at a new Cloud Storage bucket for Claude on Google Cloud's Agent Platform, Aisha, a developer at an online tutoring startup, still doesn't know whether to keep waiting or fix something.

The Claude API's Get Google-Managed Project Data Controls endpoint shows her which. She calls `GET /v1/organizations/providers/google/projects/{project_number}/data_controls` with the beta header `anthropic-beta: google-managed-data-controls-2026-09-01`; her organization must have proved that it owns the project.

In the enabled `storage` control, a `status` entry with `type` `pending` means the region is verifying the configured bucket. That entry's `failed_checks` array lists the checks that the latest reported verification attempt failed, and it is empty when none has failed. An empty array gives Aisha nothing to correct yet. A non-empty one names each failing check, with a `message` that says what failed and, where she can fix it, what to change.